The breakdown-diagnosis skill in the Claude for Manufacturing plugin covers the case where someone asks what downtime has cost and no rate is on file. Claude is told to say the rate is not set, to name both ways of setting it, `MFG_DOWNTIME_COST_PER_HOUR` and the plant profile ("update our downtime cost"), and to report the downtime in minutes and hours. No dollar-per-hour figure of any kind may appear: not a typical one, not a range, and not an example of what to avoid using.